**Two ways out of a review and storage conflict**

Setting `safeguards_storage` to `internal` is one remedy, and setting `human_review` to `disabled` is the other, when the beta Workspaces API on the Claude platform refuses to pair Anthropic's human review with External Storage for a Workspace. Each change removes one half of the conflicting pair under `inference_data_privacy`. The error that these remedies address is `human_review_on_with_external_storage`.